**Starting a Rust service that calls Claude Opus 4.6 on Amazon Bedrock. What do I add, and is there a catch?**

Add the Anthropic Rust SDK with its `bedrock` feature, plus Tokio:

```bash
cargo add anthropic --features bedrock
cargo add tokio --features macros,rt-multi-thread
```

The catch is the API version. Claude models numbered 4.6 or lower, Opus 4.6 included, don't support API version `2026-10-21` on Bedrock, and requests that send it can return a 400 error. SDKs such as Python and TypeScript avoid this by staying on an earlier major version, but the Rust SDK has no version from before `2026-10-21`.

In Rust, the fix is a header: set the client's `anthropic-version` header to `bedrock-2023-05-31` when calling those models.